**Could someone show a complete second request for Claude's bash tool? I can't picture how the command output gets matched to the command.**

The ID links them: `tool_use_id` in your `tool_result` repeats the `id` of the assistant's `tool_use` block. The request continues the same conversation, so `messages` holds the original question, the assistant's call, and a `user` message with the output. The `tools` list stays in the request. With the Python SDK:

```python
client = anthropic.Anthropic()

response = client.messages.create(
    model="claude-opus-5-6",
    max_tokens=1024,
    tools=[{"type": "bash_20250124", "name": "bash"}],
    messages=[
        {"role": "user", "content": "List all Python files in the current directory."},
        {
            "role": "assistant",
            "content": [
                {
                    "type": "tool_use",
                    "id": "toolu_01A09q90qw90lq917835lq9",
                    "name": "bash",
                    "input": {"command": "ls *.py"},
                }
            ],
        },
        {
            "role": "user",
            "content": [
                {
                    "type": "tool_result",
                    "tool_use_id": "toolu_01A09q90qw90lq917835lq9",
                    "content": "analysis.py\nprocess_data.py\n",
                }
            ],
        },
    ],
)
```